**Q: Some of our engineers already use Claude Code on the web and Remote Control. If we go from chat-only HIPAA to the unified configuration, will those stay on?**

They stay on under certain conditions. When a Claude Enterprise organization moves from the chat-only to the unified HIPAA configuration, Claude Code cloud sessions (such as Claude Code on the web), Remote Control, and cloud scheduled tasks stay on only if they were already on and available to your members. A feature that was off, or never set, is off after you apply.

Remote Control has an extra dependency: it stays on only if cloud sessions do. Unified Claude, the experience that combines chat and Cowork, starts off.